If backoff and repeated attempts never get a new repository, plugin, credential or domain entry into a Claude Tag Bundle, stop resending and put one question to your Anthropic account team: does this organization store data outside the US? For an organization that does, those additions fail each time, and updates to credentials or domain entries fail too. The Claude Tag API, a beta limited to Claude Enterprise organizations, answers these requests with `503`, a status that is usually temporary but keeps returning in this case.